**Q: What sections come out of `/process-doc`, in order?**

The `/process-doc` skill in Anthropic's Operations plugin uses a Markdown template for its standard operating procedure (SOP). It opens with a title and a header line carrying the owner, the last-updated date and the review cadence, which is quarterly or annually:

```markdown
## Process Document: [Process Name]
**Owner:** [Person/Team] | **Last Updated:** [Date] | **Review Cadence:** [Quarterly/Annually]
```

Eight sections follow: Purpose, Scope, RACI Matrix, Process Flow, Detailed Steps, Exceptions and Edge Cases, Metrics, and Related Documents. RACI stands for Responsible, Accountable, Consulted and Informed. The final section, Related Documents, holds links to related processes or policies.